The Alpha Vantage MCP Server returns stock prices, quotes and price history for any ticker, both in real time and historically. Its coverage runs across stocks, ETFs, mutual funds, options, forex, commodities and global indices. In its Claude marketplace listing, the server is described as "Licensed by major global exchanges for institutional-grade accuracy," which is the listing's own claim about the quality of the data.